Two bureaus pay for Claude out of the same balance. One of them uses it far more heavily, and the operations manager of the smaller bureau sends a weekly email asking the larger one to slow down.

Claude for Government gives tenant administrators, the people who manage the agency's overall deployment, two controls for this. A billing account holds the agency's credits and seats, and each bureau here is an organization funded by that account. First, tenant administrators divide the billing account's seat pool among the organizations that it funds. Second, they can set spend caps per organization, which control how much any one organization draws from a shared balance. The manager should ask a tenant administrator to cap the larger bureau's organization. If one group's usage must never draw down another's balance, separate billing accounts are the arrangement for that.